The `data` list holds the rows of a Usage and Cost Analytics API cost report by claude.ai project and project tag (beta, Claude Enterprise). Every row has `starting_at`, `ending_at`, a `group` object, and a `cost` object. Inside `group` are `claude_project_id` and the tag value at `tags.claude_project.<tag key>`. Inside `cost` are `currency`, `amount`, `list_amount`, and `requests`. With `rows` returned by the Python SDK's `client.beta.organization.analytics.cost.list`, this loop reads the `cost_code` tag safely when it is missing:

```python
for row in rows:
    tags = row.group.tags or {}
    cost_code = tags.get("claude_project", {}).get("cost_code")
    print(f"{row.group.claude_project_id}, {cost_code}: {row.cost.amount}")
```